A department head has one employee happily using an automation agent and wants to know whether the whole group will be able to share it, and where the product is heading. For Tasklet, Anthropic's case study described a roadmap whose near-term work included team workspaces, shared agents, and faster and cheaper computer use. These were plans at the time of writing, not finished features. The roadmap rested on the same bet that started the company: every model improvement from Anthropic makes the product better without a rewrite. Further out, CEO Andrew Lee called the vision the "Cloud Agent OS." He meant a primary workspace where business users consume other software through agents rather than switching between interfaces.